**Finance wants footnotes before I cite Anthropic's defect-search costs. Were all runs priced the same way?**

Most were, with a few exceptions. The standard figure is the platform's list cost of each run's Claude Managed Agents sessions: tokens with prompt caching, plus session runtime. An extra check on tool calls, part of the evaluation's safety setup, is excluded. Five Claude Opus 5.5 runs at `high` effort were priced only from token counts, at 5-minute cache prices, because each ran partly with the 1-hour cache duration, whose cache writes cost more. Claude Fable 5.2's own tokens were also priced from their counts, at list prices with 5-minute cache writes. In its solo runs, session runtime, under 0.2% of a run's cost, was left out.